**Is there a way to find which workspaces are tied to certain user profiles? My attempt to page backward through that search didn't work.**

Use `user_profile_ids[]` on List Workspaces (`GET /v1/organizations/workspaces` in the Claude API's beta organization API). It keeps only the Workspaces that have one of the listed user profiles attached. User profile IDs look like `uprof_...`, and a request may carry no more than 10 of them.

Backward paging isn't supported with this filter: the `before_id` cursor, which normally fetches the preceding page, isn't accepted in combination with `user_profile_ids[]`. Move forward instead by sending the response's `last_id` as `after_id` on each following request, for as long as `has_more` is `true`.